**A user setting that spans organizations and can arrive with partial values**

One personal setting in the Compliance API's `claude_user_settings_updated` activity applies across every organization that the user belongs to, and for that reason some of its changes reach `GET /v1/compliance/activities` with no values attached. For an activity that has `organization_id` set, three outcomes are possible for `previous_value` and `current_value`: a map that may be limited to the changed tools, a null, or a missing field. A returned map therefore can't be relied on as the user's full tool list. The setting is MCP tools, and its `updates` entry has the type `mcp_tools_enabled`.